When structured outputs, the feature that guarantees schema-conformant Claude responses, left beta on the Claude API on January 29, 2026, the parameter that specifies the output format changed places. Existing beta users were allowed to keep using the beta header for a transition period. The setting that had been called `output_format` moved under `output_config`, and its full path became `output_config.format`.